A research software engineer designs agent workflows for her department and is curious how a planner that starts fresh each time should get its bearings: context first, or new results first? The math-proof plugin's siege skill launches a fresh sub-agent for every step of its judge, the role that plans each round of attempts on a mathematics problem, and its plan brief fixes the order.

The instruction reads: "Read the problem, your notes, the summary, the ledger and the index first, then the previous round's result files — each file once, in full." In the run directory, that means `problem.md`, `notes.md`, `summary.md`, `ledger.md` (the numbered record of claims) and `index.md` (the status of each query) come before any worker's result. The previous round's result files follow, and each gets a single complete reading.